# Troubleshooting threshold compaction in the Claude Messages API

These entries cover threshold compaction, the beta feature (header `compact-2026-01-12`, edit type `compact_20260112`) that summarizes older context into a `compaction` block once input tokens reach a threshold.

**The summary never appears word by word in my stream.**
That is expected. Text streams in increments, but a compaction block produces a `content_block_start` event, exactly one `content_block_delta` with the finished summary, and a `content_block_stop` event. Use the start event to show a status message. In the Python SDK, test `event.content_block.type == "compaction"` on the start event and `delta.type == "compaction_delta"` on the delta, inside `client.beta.messages.stream(...)`:

```python
for event in stream:
    if event.type == "content_block_start":
        if event.content_block.type == "compaction":
            print("Compaction started...")
    elif event.type == "content_block_delta":
        delta = event.delta
        if delta.type == "compaction_delta":
            print(f"Compaction complete: {len(delta.content or '')} chars")
        elif delta.type == "text_delta":
            print(delta.text, end="", flush=True)

message = stream.get_final_message()
messages.append({"role": "assistant", "content": message.content})
```

The stream call takes `betas=["compact-2026-01-12"]` and `context_management={"edits": [{"type": "compact_20260112"}]}`.

**The block's `content` is `null`.**
No summary was generated. The API ignores the block and the conversation is left uncompacted. Retain the original messages when you send the next request.

**Details worked out in earlier thinking are gone after compaction.**
Thinking blocks located before the `compaction` block do not carry over, which leaves the summary as the only trace of that work. If you supply custom `instructions`, name the items the summary needs to preserve.

**Is it safe to delete history while using async tools?**
Not always. A tool call may still be in flight at the `compaction` block. Leaving the original messages in place, so the API removes the compacted content, is the one approach that is safe every time.